A crossword-construction tool publishes a puzzle as soon as its clue-writing helper goes quiet. One morning it shipped a grid with a third of the clues missing. The helper had stopped because the session had reached its spending cap.

In Claude Managed Agents (beta), `session.thread_status_idle` covers more than one situation. The thread, meaning the event stream in which one agent runs, may be awaiting input. It may instead be paused at the budget that all threads in the session share, in which case the event reports `stop_reason: budget_reached`. The event name alone can't separate the two, so the client must inspect `stop_reason` before treating the work as complete.

No new parser is needed. The field has the same shape as `session.status_idle.stop_reason`, so the function that handles session-level idle can handle thread-level idle as well.